**Q: Which APIs and features does Claude Platform on AWS include?**

Claude Platform on AWS, which lets AWS customers use the full Claude Platform through AWS, covers three APIs and four further features, according to Anthropic's changelog. The APIs are the Messages API, the Files API, and the Message Batches API. Alongside them, the offering includes Claude Managed Agents, Agent Skills, tool use, and code execution.

A team that needs Claude Managed Agents as well as the Message Batches API, for example, finds both there, with authentication through AWS IAM and payment on a single AWS invoice. Anthropic adds that new features and betas arrive the same day they reach the Claude API.